Aiko, a financial coach who codes on weekends, rewrote her assistant's instructions to sound friendlier. She refreshed the page and the replies did not change.

In the copilot-kit-ag-ui quickstart from the anthropics/claude-quickstarts repository, an edit to `agents/financial-assistant.md` needs two more steps. A bare `ant apply --yes` publishes the new version of the Claude Managed Agent, and the server must be restarted to pin it.

First-time setup is different:

```sh
npm install
ant apply --yes agents environments
npm run dev
```

The middle command runs once and needs version 2.0 or later of the `ant` CLI. The `--yes` flag is used where there is no terminal for the confirmation prompt, as when Claude Code runs the command. `npm run dev` starts the server on :8787 and the web app on :5173.